# Lab Exercise: Annotate a Two-Strategy Request

Read the Python SDK request below and answer the four prompts that follow it. The request uses context editing, a beta Claude API feature that removes older content from the prompt on the server, with Claude Opus 5.6.

```python
client = anthropic.Anthropic()

response = client.beta.messages.create(
    model="claude-opus-5-6",
    max_tokens=16000,
    messages=[{"role": "user", "content": "Search for recent progress in battery recycling."}],
    tools=[{"type": "web_search_20250305", "name": "web_search", "max_uses": 5}],
    betas=["context-management-2025-06-27"],
    context_management={
        "edits": [
            {
                "type": "clear_thinking_20251015",
                "keep": {"type": "thinking_turns", "value": 2},
            },
            {
                "type": "clear_tool_uses_20250919",
                "trigger": {"type": "input_tokens", "value": 50000},
                "keep": {"type": "tool_uses", "value": 5},
            },
        ]
    },
)
```

**1. Name the two strategies.** The first entry is thinking block clearing, which here retains thinking from two recent assistant turns. The second is tool result clearing. A single request may carry both.

**2. Could the entries be swapped?** No. Whenever more than one strategy appears, `clear_thinking_20251015` must be the first item in the `edits` array.

**3. At what point does tool result clearing begin, and what if the `trigger` line were deleted?** Clearing starts once the prompt exceeds 50,000 input tokens. Without `trigger`, the default threshold of 100,000 input tokens applies. The threshold can also be expressed in `tool_uses` rather than `input_tokens`.

**4. Suppose the history holds twelve searches when the threshold is crossed. Which survive?** The `keep` value of 5 preserves the five most recent tool use/result pairs, because the API removes the oldest tool interactions first. Deleting that `keep` line would fall back to the default of 3 tool uses.

Note that `keep` appears in both entries with different units: `thinking_turns` for thinking and `tool_uses` for tool results.